Programmatic tool calling, the Claude developer platform feature that lets Claude call a developer's tool from Python running in the sandbox, is generally available according to the Building blocks workshop README in `anthropics/cwc-workshops`. The README attaches one requirement: the same request has to include a code execution tool whose version is `20260120` or later.